**Secrets in the Claude Tag Bundle credential endpoints**

Create Bundle Credential, in the beta Claude Tag API, stores a credential on a Bundle without trying its secret against the service, and no response returns that secret. The two read endpoints withhold it as well:

```
GET /v1/organizations/claude_tag/bundles/{bundle_id}/credentials
GET /v1/organizations/claude_tag/bundles/{bundle_id}/credentials/{credential_id}
```

The first is List Bundle Credentials, which orders results newest first by `created_at`. The second is Get Bundle Credential, which returns a single credential.